Records passed along the `rfq-to-quote` chain in Claude for Manufacturing, a plugin from Anthropic, are governed by shared contracts. For the output of the step 7 design work, and for what the Gate 3 approval moves, the skill refers Claude to `../../shared/contracts/geometry-estimate.md`. For the handoff, which carries `geometry_path`, `bid_decision_state` and `inquiry_state` among its fields, the governing document is `../../shared/contracts/intake-form.md`.